Noor leads AI adoption at a manufacturer and wants to know how much work Claude does in the background without someone typing to it. Message counts tell her how often people write to Claude, which is a different question.

The metric she needs is dispatch turns, found in the Claude Enterprise Analytics API. Dispatch turns measure autonomous background work, and they are exclusive to Claude Cowork, so Chat and Claude Code have no such figure to compare against. The Analytics API is available on the Enterprise plan only and aggregates its data per day.

Dispatch turns are part of per-user daily activity, next to distinct sessions started, tool actions completed, messages sent, skill invocations, and connector invocations. Noor asks her analyst to pull dispatch turns and messages sent for each user, which lets her see background work separately from typed messages across the pilot teams.